A maintainer of an open-source linter wants to flag malformed choice lists in Model Context Protocol (MCP) servers. He has been hand-writing rules and would prefer a machine-readable description, along with the JSON Schema version it was written for.

MCP proposal SEP-1330 (created 2025-08-11) included one: a JSON meta-schema, meaning a schema that describes valid enum schemas. It was proposed as the replacement for the `EnumSchema` that the MCP specification's `schema.json` contained at the time. It targets JSON Schema draft-07 and declares this at the top:

```json
"$schema": "https://json-schema.org/draft-07/schema"
```

The meta-schema shows him the design as it was accepted. SEP-1330 has reached Final status and is preserved as a historical record, so later protocol changes do not appear in it. The rules his linter enforces should follow the current MCP specification and its changelog, which are authoritative.